# Supplying environment variables to a local MCP server with `envHelper`

In Claude Desktop on 3P, administrators list MCP servers in the `managedMcpServers` key. An entry whose `transport` is `stdio` runs a local command, and it can receive environment variables in two ways. The `env` object holds fixed values. The `envHelper` string names a script that writes environment variables to stdout as a JSON object. The app runs that script when the local server starts and caches the result. Where both define the same variable, the helper's value wins over `env`.

The script's outcome decides whether the server runs at all. A failed helper means the server does not start, and a well-written helper fails deliberately when one of its values comes out empty. Printing nothing also counts as failure, so a script with no variables to set prints `{}`.

One script can serve several entries, because it normally runs with `CLAUDE_CODE_MCP_SERVER_NAME` set to the entry's `name`. The script should wrap that variable in double quotes, check it against the names it expects, and keep it out of any other command it runs.

How long a cached result stays usable is set by `envHelperTtlSec`, an integer number of seconds that defaults to 300 and is checked when the server starts or restarts. Keep it at or below the lifetime of any token the helper returns. With a longer value, a server that crashed on an expired token can come back with the same stale values until the time runs out.

An `envHelper` value delivered by a bootstrap server takes effect only once the user approves it, unless machine-scoped device management set that server's address; `trustBootstrapDelivery` overrides this default. Values from an MDM profile, the local configuration file or the Enterprise Admin Console need no approval.